**Can't find the export button in the Claude iPhone app. Where is it?**

There isn't one in the mobile apps: a data export can't be run from Claude for iOS or Claude for Android. Use the Claude web app or Claude Desktop instead. Open Settings > Privacy and click "Export data". These steps export user information and chat history for individual users on the Free, Pro, Max, and Ultra plans. Once Claude finishes processing the request, you receive a download link by email at the address associated with your account.